**Where to discuss MCP scopes and fine-grained authorization**

Questions about structured denials, remediation hints or Rich Authorization Requests under RFC 9396 in the Model Context Protocol (MCP) belong in the SEP-2643 / fine-grained authorization thread of the `#auth-ig` Discord channel. Step-up authorization, advertising scopes per tool and accumulating scopes on the client side have their own `#auth-ig` thread. Both topics were still active when the MCP Authorization Interest Group consolidated them, and their old homes, `#auth-wg-fine-grained-authz` and `#auth-wg-tool-scopes` respectively, can now only be read.